customer-evidence, a skill in the Endgame plugin for Claude, does three things with source-backed customer evidence for GTM (go-to-market) work: it finds the evidence, evaluates it and packages it. The skill is meant for moments when a user asks for customer proof, examples, quotes, references, case-study material, win evidence or product feedback.